Missing facts are the first thing to fix in a weak Claude prompt, ahead of its wording. What an app on Claude Platform gets back depends mostly on what the prompt puts in. A dental reminder prompt that never says the message is a text, and never gives the practice name or phone number, leaves Claude to write something general. Adding those facts comes first, and reworking the phrasing comes after.